# Write Less or Pay for Speed: Two Routes to a Faster Finish on Claude Platform

The time to finish a Claude API request depends heavily on the writing phase. Output tokens come out one after another, and thinking tokens belong to that count just as visible text does. Any token left unwritten is subtracted from the wait, and that makes the amount of output a latency lever.

**Route one: fewer tokens.** A prompt can state the shape the answer should take, preferably with a sample answer. Given that target, Claude stops narrating its path to the result. A lower effort level, the setting for how many tokens the model spends, also reduces output. Neither change adds cost. Both carry risk: a tight shape can drop content the task requires, and lower effort gives up some capability.

**Route two: fast mode.** The `speed` field on a request controls fast mode. The model stays the same, so the price of the added speed is money and capability is untouched. For that reason fast mode ranks first among the tradeoff levers, the group that gives up dollars, capability or answers in exchange for seconds.

**Comparing them.** Both routes act on the same part of the wait, so they belong in one comparison:

1. Run each candidate on your own workload and score it on an eval, a fixed set of tasks with quality checks.
2. Record what the output shape or the lower effort level achieves alone.
3. Measure fast mode and charge its cost against the project's cost limit.
4. Report the fast mode result next to the no-cost results.

A change being free does not excuse it from testing. The shape and effort candidates need the eval exactly as much as fast mode does.